**Fewer tokens, more turns**

Seven turns versus five: in a March 20, 2026 Claude Cookbook experiment, the run with the smaller context was the one that needed more steps. Its history had been swapped for a summary, and the research agent then made two extra `search_files` calls, a tool defined for that demo, before answering. Those late turns were small, each under 6,000 tokens of context. The run that behaved this way used compaction, the Claude API's `compact_20260112` context edit under the `compact-2026-01-12` beta, while the five-turn baseline used no context management.